An in-house lawyer at a logistics company pastes two paragraphs of a regulation, and one sentence refers to an exception that isn't included. He worries that an AI tool will quietly guess at the missing part and build a policy change on that guess.

In Anthropic's claude-for-legal repository, the regulatory-legal plugin's `policy-redraft` skill, which drafts proposed policy fixes, addresses this directly. When the rule text is partial or ambiguous, the skill tells Claude to apply the "no silent supplement" rule from the plugin's CLAUDE.md configuration file. Claude is to offer four options: paste the full text, point at the primary source, run a web search with the results carrying a verify tag, or stop. Then it is to wait for his answer. The choice of how to fill the hole stays with him.